A competitor has two hundred blog posts and Yuki's fitness-app company has thirty, but she doubts the count alone shows who is ahead. The competitive-brief skill (`/competitive-brief`) in Anthropic's marketing plugin, found in the knowledge-work-plugins repository, includes a Content Quality Assessment that judges content on five measures.

Depth asks whether it is surface-level or comprehensive. Freshness asks whether it is regularly updated or stale. Engagement looks at whether posts get comments, shares and links. Production value separates text-only material from multimedia. Thought leadership asks whether the content offers original insights or rehashes what already exists.

This assessment sits within the skill's content gap methodology, next to the tables that record which topics and formats each company has. Those tables show whether content exists, and these five questions show how good it is. Yuki can apply them to the rival's large archive.